Dana runs IT administration for a holding company, and over three years different departments have set up their own Claude organizations under the company's parent organization. She keeps a spreadsheet of them, updated whenever someone remembers to email her, and she suspects it is missing a few.

The Compliance API can replace the spreadsheet. Its List organizations endpoint, `GET /v1/compliance/organizations`, lists the organizations under the parent organization. One request gives Dana the inventory directly from Anthropic:

```bash
curl https://api.anthropic.com/v1/compliance/organizations \
    -H 'anthropic-version: 2026-10-21' \
    -H "Authorization: Bearer $ANTHROPIC_COMPLIANCE_API_KEY"
```

The response carries a `data` array with one object per organization, including its name, unique identifier and creation time. If `has_more` comes back true, further organizations exist beyond that response and Dana needs to request the next page.